# Design Note: Release Manager Roles Across Overlapping MCP Cycles

The Model Context Protocol (MCP) process proposal SEP-3398, accepted 2026-10-14, gives each specification release cycle two coordinators, a primary and a secondary release manager. Cycles last eight months and overlap by two, so the roles must be clear when two releases are active.

**The overlap.** For those two months the sitting secondary holds two posts. They support stabilization of the current release and, as primary of the following cycle, lead its planning together with the incoming secondary. The outgoing primary is not relieved early and answers for the current release through publication.

**The first pair.** Core Maintainers select the initial primary and secondary within two weeks of adoption, and that first primary need not have served as a secondary. The pair's opening duty is to publish the transition calendar, the review meetings, and exact deadlines for the freezes, the SDK beta, and the release. The calendar opens the first Core Maintainer review window when the process becomes operational and shuts it at the March release's calculated soft freeze, the cutoff for included proposals to be Final and merged. Meetings that cannot fit the whole agenda lead time and voting period are not scheduled.

**The first overlaps.** Late January 2027 is when planning for the September 2027 release starts, and late July 2027 is the start for March 2028. After that, cycles run on the full recurring calendar.

**A standing duty.** Release managers maintain the public SDK readiness summary. It lists SDK versions, conformance results, gaps, owners, and expected resolution dates. SDK maintainers report their conformance results and outstanding blockers to the release managers.